An IT administrator at an architecture studio has been messaging colleagues one by one to ask which add-ons they use with Claude, then typing the answers into a spreadsheet. A single request can supply recorded numbers. The Claude API's beta Get Plugin Usage endpoint reports per-plugin installs and invocations for the organization across Claude Code, Cowork, and Chat and Cowork unified (Cowork's features inside claude.ai chat).

The administrator needs an API key that carries the `read:analytics` scope. With that key stored in the `ANTHROPIC_API_KEY` environment variable, the basic call is:

```bash
curl https://api.anthropic.com/v1/organizations/analytics/plugins \
    -H 'anthropic-version: 2026-10-21' \
    -H "Authorization: Bearer $ANTHROPIC_API_KEY"
```

The key travels as a bearer token in the `Authorization` header, and the rows come back sorted by plugin name.